**Delaying sign-in until a tool needs the account**

Suppose an MCP (Model Context Protocol) server for Claude has one tool that looks up public information and another that reads the user's own records. The developer may want people to start on the first tool immediately, with sign-in postponed until Claude gets to the second. This only makes sense when part of the toolset works without an account. The flow that provides it is called lazy authentication.